**How to let customers pay for Claude usage in your app**

Linked billing, launched in beta on November 17, 2026, allowed the customers of an app to cover its Claude usage through their own Claude organization. These steps follow the feature as it launched, using a summarization app built on Claude Haiku 4.5.

1. **Check whether the customer qualifies.** Linked billing worked for customers whose organization pays Anthropic directly for API usage.
2. **Opt in to the beta.** The feature used the `user-profiles-billing-2026-10-01` beta header.
3. **Wait for the link.** The choice of payer became available once a customer had linked their organization.
4. **Choose the payer request by request.** The app set `billing_policy` on each call to `/v1/messages` or `/v1/chat/completions`.
5. **Plan for the customer's controls.** From the Claude Console, a customer could place a spend cap on the app or unlink it, so the app's design should allow for both.

Editing the request code is also an opportunity to review its sampling parameters. According to the November 16, 2026 release note, text generated by Claude Haiku 4.5 carries Anthropic's text watermark on supported platforms, and so does text from Claude Opus 4.6, Claude Opus 4.5 and Claude Sonnet 4.5. A summarizer that sets `temperature` to a non-default value on one of those four models might produce text without the watermark. Non-default values of `top_p` or `top_k` have the same possible effect.